While writing settings for his agency's developers, Dmitri keeps mixing up two long key names that deal with plugin catalogs in Claude Code. In a teammate's file he sees shorter names and asks whether those are valid or a mistake.

They are valid. Claude Code 2.1.232 began accepting two friendlier aliases for its marketplace settings, each mapping to one existing key:

| Alias | Existing setting |
|---|---|
| `additionalMarketplaces` | `extraKnownMarketplaces` |
| `allowedMarketplaces` | `strictKnownMarketplaces` |

So `additionalMarketplaces` is another name for `extraKnownMarketplaces`, and `allowedMarketplaces` is another name for `strictKnownMarketplaces`. Because they are aliases, Dmitri can write either spelling of a pair. His teammate's file depends on version 2.1.232, the release in which the shorter names were first accepted.